**Do inline agents and outcome evaluations each get their own access token? I read that every agent has a separate identity.**

These two are exceptions. In Claude Managed Agents, a workload authorization grant (`wag`) credential (beta) normally yields one access token per agent per credential. An inline agent or an outcome evaluation receives no separate token: both use the token of the session's agent.

This affects what you register with the MCP server's authorization server. If it asks for agent IDs, include every agent that calls the server in a multiagent session. An inline agent uses the identity of the session's agent, so the session agent's ID is the one that represents it.